**Q: I saved `video.yuv` and `audio.pcm` from my Zoom bot. ffplay should detect the format on its own, like it does for an MP4, shouldn't it?**

A: No. Raw YUV video and raw PCM audio files captured with the Zoom Meeting SDK for Linux have no headers, so you must specify the format explicitly whenever you play or convert them with ffplay or ffmpeg. The Linux Meeting SDK guide in the Zoom plugin for Claude gives these playback commands:

```bash
ffplay -video_size 640x360 -pixel_format yuv420p -f rawvideo video.yuv
ffplay -f s16le -ar 32000 -ac 1 audio.pcm
```

The video flags state the frame dimensions, the pixel format and that the input has no container. The audio flags state the sample format, sample rate and channel count.